**Q: How does Claude know when to write notes to memory? I never put that in my prompt, and I'm running context editing too.**

Two prompts come from the platform when the memory tool and context editing (beta) are combined on the Claude API. First, the memory tool tells Claude to save its progress as it works. Second, as the context approaches the clearing threshold, the API warns Claude to save important information before it is cleared.

The second prompt has an exception: Claude Opus 5.6 and Claude Sonnet 5.6 don't get that warning from the API. On those two models, test whether Claude saves what it needs in time. If it loses something from a particular tool's results, add that tool to `exclude_tools`, which stops the clearing but leaves the results occupying context.